A business with no CRM connected can still do CRM work in Anthropic's Small Business plugin, because one skill falls back to a built-in spreadsheet CRM. Connecting any one of four products (HubSpot, Monday.com, Salesforce or Zoho CRM) opens the connected path instead, and five further connectors can be used optionally: Calendar, Notion, RingEx Chat, Trello and Zoom. The skill with this requirement and this spreadsheet fallback is `crm-autopilot`.